Two value forms are valid for `--output`, a flag shared by `setup init` and `setup renew-cert` in the setup component for MCP tunnels on Claude Platform (research preview). `dir:/path` selects a directory, and `k8s-secret:NAME` selects a Kubernetes secret. The flag is required unless the command is running in a Kubernetes pod.

```bash
setup renew-cert --output dir:/path
setup renew-cert --output k8s-secret:NAME
```